`ANTHROPIC_AUTH_TOKEN` holds a short-lived `org:admin` token after an `ant` CLI admin sign-in to a Claude Console organization, and nothing renews it in that variable. Once requests start returning 401, rerun the export, which gets a new token if the old one has expired:

```bash
export ANTHROPIC_AUTH_TOKEN=$(ant auth print-credentials \
  --profile admin --access-token)
```

If 401 responses continue, sign in again with the same `ant auth login` command you used originally, then export once more.